# Questions about names and sort order in Get Connector Usage

These answers cover the Claude API's beta endpoint `GET /v1/organizations/analytics/connectors`, which reports connector usage for Claude Enterprise organizations to API keys with the `read:analytics` scope.

**Why does the response say "atlassian" when the connector was called "mcp-atlassian"?**
Connector names come from several sources, and the endpoint normalizes them. Both "mcp-atlassian" and "Atlassian MCP server" are reported as "atlassian".

**Must a filter use the normalized name?**
No. `filter[]=connector_name:{value}` is case-insensitive, and a display name finds its normalized form, as 'GitHub MCP' finds 'github'. Some rows hold an opaque connector id in `connector_name`; for those, the filter also matches the readable name in `connector_display_name`.

**In which direction are rows sorted?**
The `order` parameter takes `asc` or `desc`. Without it, the endpoint's own sort column, `connector_name`, runs ascending, and a metric named in `order_by` (such as `distinct_user_count`) runs descending, which produces a top-N ranking.

**Can `order` be sent by itself?**
Yes, on an ungrouped request. With `order_by` omitted, it applies to the default sort field, so this lists connectors in descending name order:

```
GET /v1/organizations/analytics/connectors?date=2026-06-10&order=desc
```

**Why did that request return 400 after `group_by[]=user_id` was added?**
A lone `order` is rejected when the request also has `group_by[]`, or a filter on `product`, `rbac_group_id` or `user_id`. An explicit `order_by=connector_name` is rejected in those same cases. A filter on `connector_name` is not among them. To control direction on grouped results, pair `order` with a metric, for example `order_by=distinct_user_count&order=asc`.